**Entra ID, access-token mode. How do I get a token whose audience is my gateway?**

Add the gateway's API scope to `scopes`. In the `inferenceGatewayOidc` object of Claude Desktop on 3P (third-party deployments), `scopes` is one space-separated string, and access-token mode needs it to include the API scope of your gateway, proxy or server. With Microsoft Entra ID the scopes determine the token's audience, so leave `resource` unset and use a scope like this one:

```json
{
  "inferenceGatewayOidc": {
    "clientId": "<client-id>",
    "issuer": "https://login.microsoftonline.com/{tenant-id}/v2.0",
    "bearerTokenType": "access_token",
    "scopes": "api://<server-app-id>/.default"
  }
}
```

In this mode the app adds `offline_access` itself unless `appendOfflineAccess` is turned off. The key is deprecated in favor of `inferenceIdpOidc` but still works.